To see Claude agents carry a financial services workflow from start to finish, viewers can watch a working demo that Anthropic put into one of its on-demand sessions. Both deal-side and operations workflows appear, chosen as representative of the field, and the agents work on the documents and data such workflows actually rely on. That end-to-end demonstration is part of "Claude for Financial Services: Putting agents to work."